Olu operates a self-hosted environment runner for his company's build team, and the runner supplies a collector address when it launches Claude Code. A developer has a different address in `~/.claude/settings.json`, and Olu is about to write a script to strip it out.

On Claude Code v2.1.251 or later he can skip the script. A self-hosted environment runner, or the desktop app, can set an OTLP (OpenTelemetry protocol) endpoint in the environment it starts Claude Code in. Claude Code then removes developer-set variables just as it does for managed settings, and it keeps the variables that the runner or app provided.

For an endpoint, the managed-settings rule is that setting `OTEL_EXPORTER_OTLP_ENDPOINT` removes every developer-set per-signal endpoint, such as `OTEL_EXPORTER_OTLP_LOGS_ENDPOINT`. Olu should confirm that his sessions run v2.1.251 or newer, since the behavior requires it.